**How to audit a Claude API integration for older version identifiers**

Two identifiers in a codebase signal that Anthropic has published migration steps for the feature in use. One belongs to the computer use tool and the other to the Skills API.

1. Search the repository for both strings.

```bash
grep -rn -e "computer_20251124" -e "skills-2025-10-02" .
```

2. Handle matches for `computer_20251124`. This is the earlier version of Claude's computer use tool. Its migration target is the toolset `computer_toolset_20260801`, and the steps between the two are documented.

3. Scope the computer use work beyond the version string. The toolset involves configs, member tools and batch actions, and results carry a `toolset_name`. List the code that declares the tool and the code that deals with results, and check each part against those four topics.

4. Handle matches for `skills-2025-10-02`. The Skills API is served at `/v1/skills`, and it has its own documented migration steps away from this identifier. Find the callers of that path so that they can be reviewed together.

```bash
grep -rn "/v1/skills" .
```

5. Locate the skills themselves. An Agent Skill is laid out as a folder and uses a file called `SKILL.md`, which has a defined format. A file search gives an inventory of the skills kept in the repository.

```bash
find . -name "SKILL.md"
```

Track the results as two work items, since each feature has its own set of migration steps.